**Troubleshooting rejected requests to `/v1/organizations/analytics/artifacts`**

These entries cover the Claude API's Get Artifact Activity endpoint, which reports one day of an organization's artifact creation.

**The date is refused.** Check three things. The `date` parameter must be present, it must be a UTC date formatted YYYY-MM-DD, and it cannot fall before 2026-01-01. If the date is too recent, the error message names the latest day available.

**A filter returns 400.** An unsupported `filter[]` dimension causes this status. The endpoint supports five:

- `artifact_type`: a canonical MIME type such as `text/markdown`, or `other`
- `is_shared`: `true` or `false`
- `product`: a surface that creates artifacts
- `rbac_group_id`: an RBAC group identifier
- `user_id`: a tagged id of the form `user_...`, as responses emit it

**`product:chat_cowork_unified` is not accepted.** That value stands for Chat and Cowork unified, and it works as a filter value only where Chat and Cowork unified is available.

**No `office_agent` rows appear.** The organization analytics endpoints share five canonical Cost & Usage product names: `chat`, `claude_code`, `cowork`, `office_agent` and `chat_cowork_unified`. The artifacts endpoint uses only the four that create artifacts, which leaves out `office_agent`.

**A product parameter copied to another analytics endpoint behaves differently.** Product support is not uniform. On `/plugins`, only `cowork`, `claude_code` and `chat_cowork_unified` occur, since those are the surfaces with plugin attribution. `/apps/chat/projects` has no product dimension, and it rejects a `product` entry in either `group_by[]` or `filter[]`.